**Who at Anthropic can see retained prompts and outputs**

Each time a reviewer accesses a retained conversation, the access goes into a tamper-proof log, and reviewers can neither alter nor suppress the entry. Access is limited to a small group of approved reviewers working through a controlled path, such as after Anthropic's automated trust and safety systems flag content as potentially harmful. Outside that path, the default is that nobody on Anthropic's staff can read the data. These protections belong to the 30-day retention policy for covered models (Mythos-class models and similar future models that Anthropic designates).